The Anthropic Java SDK repository is one of two places to confirm an unfamiliar binding for Claude Managed Agents (beta), and the relevant docs page is the other. A binding here means a class, method, namespace, field or behavior as it exists in Java. Developers should look these up instead of guessing. Extrapolating from a cURL payload or from another language's SDK is specifically warned against, as neither is a reliable guide to the Java bindings.